**Q: Which Claude API call tells me about the block on one specific connector in my organization?**

Use Get Connector Request Block, part of the Connectors API: `GET /v1/organizations/connector_request_blocks/{directory_connector_id}`. It retrieves your organization's Connector Request Block for a single directory connector. That block is the object that stops members from asking for the connector. Put the ID of the connector's directory listing (prefixed `mcpd_`) in the path. If the connector is not blocked, the call returns `404`.

The Connectors API is in beta, so each request needs the header `anthropic-beta: ce-connectors-2026-09-16`. Only Claude Enterprise organizations can use it. Claude Platform (Claude Console) organizations and organizations with HIPAA readiness enabled cannot.